Eight hours was the time DXC Technology needed to get a working agent for a regulated workers' compensation calculation, by the account of Bill Pieroni, a DXC executive. The team gave Claude five kinds of material: the regulations, the legislation, documented rules, DXC's system algorithms and DXC's own calculators. The result was what DXC calls a Smart App, an agent built for one job. "We stood a working SmartApp up in eight hours," Pieroni said in Anthropic's customer story about the company.